A slower decision step was outweighed by a much faster lookup step in a Claude API latency test that the Claude Cookbook published in November 2026. Opus 5.5 took 3.1 seconds to decide a claim after gathering three facts itself, and 4.2 seconds when deciding from findings handed to it. Gathering those facts, however, fell from 6.8 seconds in sequence on Opus 5.5 to 1.5 seconds, since three requests ran in parallel on the faster Haiku 5.5. The parallel requests were subagents, each with its own `messages` array. Effort was low throughout, and repeat runs may give different numbers.